**Specific feedback to Claude**

Specific feedback is one of the habits of effective Claude users when they refine a draft. It means naming the exact changes you want in place of a general direction. "Make it shorter" is an acceptable instruction. "Cut the first two paragraphs and make the conclusion more action-oriented" is better, since it tells Claude which material to remove and how the ending should change.